# Design note: reviewing Claude Code and Cowork sessions under the HIPAA configuration

**Scope.** A HIPAA-ready Claude Enterprise organization has the HIPAA configuration applied to Claude Code (local mode) and Claude Cowork (local mode). This note records which review paths exist and which of them Anthropic's Business Associate Agreement (BAA) covers.

**Session review.** The Compliance API is the covered path. Local sessions from both products appear in it when the Compliance API is turned on for the organization, and they are readable for up to 30 days, so reviews have to fit that window. One exception matters: while the organization has zero data retention (ZDR) for Claude Code, the Compliance API doesn't capture Claude Code sessions.

**Telemetry.** OpenTelemetry export to the organization's own monitoring tools keeps working. The BAA doesn't cover it, and the organization is responsible for the data that it exports. Cowork events include session content by default. That content can be left out, so the choice should be made before export begins.

**Usage numbers.** Claude Code usage analytics is not available. The terminal reports `/usage`, `/stats` and `/insights` are available and covered.

**Paths ruled out.** The design can't depend on the following features, which send session content out of Claude Code or Cowork and are not available under the configuration:

- session transcript export from Claude Desktop
- publishing and sharing artifacts, public links included
- uploading files from a Claude Code session to a member's Claude account
- feedback, bug reports, ratings and surveys
- crash and error reports to third-party tools